**I'm building a campaign tracker in Claude Sheets and want one cell to hold several channel tags picked from a list. How do I let a dropdown accept more than one choice?**

You can't do that for now. A dropdown that accepts several choices in one cell is called a multi-select dropdown, and that feature isn't available yet in Claude Sheets, the beta spreadsheet built into Claude. Ordinary dropdowns and checkboxes do work: right-click a cell, select "Insert," then select "Dropdown" or "Checkbox." For your tracker, one option is to give each channel its own checkbox column, so a campaign that runs on three channels gets three checked boxes. Claude can add the dropdowns or checkboxes for you if you ask.